Availability of programmatic tool calling, in which Claude calls your tools from code it executes, covers four platforms, each with stable status: the Claude API, Claude Platform on AWS, Claude Models on Google Cloud (Anthropic managed), and Microsoft Foundry (hosted on Anthropic). One limit accompanies that availability. The feature is built on code execution containers, with data retained up to 30 days, so it is not eligible for zero data retention (ZDR). It needs code execution tool version `code_execution_20260120` or later.